Anthropic's frontend-design skill, part of the Frontend Design plugin in claude-plugins-official, asks Claude to keep the tone of interface copy conversational. It lists what that involves: plain verbs, sentence case, no filler, and a tone matched to the brand and the audience. The skill adds one more rule for interface text: "Let each written element do exactly one job."